A public library's book-hold system has a reviewing agent described only as "Reviews code." The developer finds that the agent in charge has little to go on when deciding whether to call that helper or what to send it.

In a multiagent session on Claude Managed Agents (beta), the lead chooses whom to spawn from each listed agent's `name` and `description`, so the description is written for the lead to read. A useful one says what the agent does, which inputs to hand it and what it reports back. For a concurrency reviewer created with `client.beta.agents.create` in the Python SDK:

```python
name="Concurrency reviewer",
description="Read-only reviewer for race conditions, deadlocks, lost updates, and retry/idempotency bugs. Give it the changed file paths and the invariants that must hold; it reports findings with file:line evidence. Spawn several on the same change for independent reviews.",
```

The inputs are the changed paths and the invariants, such as "one copy, one active hold." The output is file:line evidence. The last sentence tells the lead that this one agent can be spawned several times for independent passes.